Anthropic's Admin API can handle the Claude side of customer-managed encryption key (CMEK) setup on Claude Platform: adding a Google Cloud KMS key and attaching it to a workspace. These are the same tasks that the Data retention page in the Claude Console covers by hand. Creating the key, labeling it and granting Anthropic's service account access are separate steps done in Google Cloud. Attaching a key can't be undone, so a script should target the right workspace and key.